# Worked example: a Python SDK migration with Claude Code on Windows

A developer runs Claude Code 2.1.239 (August 21, 2026) on a Windows PC and on a Mac. Her Python project still uses version 0.x of the `anthropic` package.

**Migrating the code.** On the PC she runs the command that 2.1.239 added for moving Python projects from `anthropic` 0.x to 1.x:

```text
/claude-api upgrade
```

That release also updated the Python reference in the bundled `claude-api` skill for 1.x. One detail she checks afterward is timeouts, which use `anthropic.Timeout` in 1.x and not `httpx.Timeout`.

**Reaching the other machine.** She asks Claude to pass a note to her session on the Mac. Cross-session messaging came to Windows in 2.1.239, as it already existed on macOS and Linux, so the PC session finds the Mac session with `ListAgents` and writes to it with `SendMessage`. The same release made `ListAgents` report the calling session's own name, the one peers address it by, and added live teammates to `ListAgents` and `/list-agents`.

**Moving to a cloud session.** There, a plugin she synced from claude.ai is listed as `linter@synced`, the form introduced in 2.1.239. She also installed a plugin named `linter` herself, and the synced one never overrides it. `claude plugin disable linter@synced` switches the synced copy off, and `claude plugin enable linter@synced` switches it back on.

**Clearing the conversation.** Back on the Mac in fullscreen, she presses Cmd+K twice and gets only a repaint. Version 2.1.238 (August 20, 2026) removed the double-press `/clear` shortcut from Cmd+K and Ctrl+L, so she types `/clear`.